Before changing `claude-fable-5-1` to the newer ID, audit the code with four questions. Does it edit earlier turns? The check on edited history now applies to all accounts. Does it hand conversations back to older models? They can't read the new thinking blocks. Does it send `computer_20251124`? Outside Amazon Bedrock that yields a 400. Does it name an advisor model for the advisor tool? Only `claude-fable-5-2` and `claude-mythos-5-2` are accepted when the new model is the executor. Together these are the breaking changes in Claude Fable 5.2.